Having just installed a Claude plugin for her document templates, Hannah, a bookkeeper at a design studio, looks for a command that switches it on. She has an invoice to build and is unsure how to begin.

The plugin is the Carbone Skill, the official reference for the Carbone templating language, and it activates automatically when a user asks about Carbone templates or document generation. Hannah only has to ask her question. The marketplace listing suggests these prompts:

- "Create a Carbone DOCX invoice template with line item loops and a total"
- "How do I use conditional formatting in a Carbone XLSX template?"
- "Add date and currency formatters to this Carbone template"
- "Design a Carbone PPTX template that loops over slides with dynamic images."

The first prompt matches her invoice, so she types it to Claude as written.